**Briefing for administrators: access to Claude Dashboards and Claude Motion**

*What was announced.* An entry in the Claude changelog dated October 8, 2026 said that two new capabilities, Claude Dashboards and Claude Motion, were now available in beta. Anthropic tagged the entry as a feature under Artifacts. Claude Dashboards produces dashboards from a user's data, and Claude Motion produces animated explainers.

*Who could use each one.* Plan eligibility differed between the two betas at the time of that announcement:

- Claude Dashboards was in beta on paid plans.
- Claude Motion was in beta on Team and Enterprise plans.

Team and Enterprise were the only plans that the announcement named for Claude Motion, whereas it described the availability of Claude Dashboards with the broader phrase "paid plans."

*What Enterprise admins need to do.* For organizations on an Enterprise plan, neither feature is switched on at the start. Both Claude Dashboards and Claude Motion are off by default there, and it is an admin who enables them. The control is found in Organization settings > Artifacts, which matches the Artifacts label that the changelog gave the release.

*A first check for support questions.* If someone in an Enterprise organization reports that they cannot get a Claude Dashboards dashboard or a Claude Motion animation, the default setting is one thing to look at, since the features remain off until an admin turns them on in Organization settings > Artifacts.